While debugging a podcast transcript summarizer written in Java, a developer looks at a raw response from the Claude API and spots a property he wants to record. His editor offers no accessor for it on the typed response object. His first idea is to parse the JSON body a second time himself and pull the value out.

The Anthropic Java SDK provides a method for this: `_additionalProperties()`, written with a leading underscore. It gives access to undocumented response properties. The method exists because the SDK, although typed around the documented Claude API, also supports parts of the API that are undocumented or that it doesn't support yet.

So the summarizer can keep using the typed accessors for documented fields and call `_additionalProperties()` to read the one property that the types don't cover.